**How do I hand my own flags to the launcher that wraps Claude Code?**

*Our company launcher takes a `--profile` option. Claude Code runs it through `CLAUDE_CODE_PROCESS_WRAPPER`, but where does the option go?*

Put it right after the launcher's path, in the same value:

```text
/opt/corp/launcher --profile cc
```

That format works for the `CLAUDE_CODE_PROCESS_WRAPPER` environment variable (Claude Code v2.1.208 or later) and for the equivalent `processWrapper` setting (v2.1.210 or later). Your script then has to strip those arguments before its `exec` call, so that only the Claude Code command gets executed.

Claude Code parses the value as an argument list, not as a shell command, so variables and globs don't expand, and an unquoted `;`, `|`, `&` or `$(` is rejected as a configuration error. On Windows the variable is ignored and processes start unwrapped.